**Do I have to stack several roles on a self-hosted sandbox worker, or give it admin? It touches environments, sessions and skills, so I'm a bit lost. Claude Models on Google Cloud (Anthropic managed).**

One role is enough, and it needn't be admin. `roles/claude.user` and `roles/claude.admin` each include every Google Cloud IAM permission the worker needs. Grant the role on the Google Cloud project.

The worker relies on `environments.processWork` to poll for work and to acknowledge, send heartbeats for, stop and update work items. Running a session takes further permissions, for example:

- `sessions.get` to read the session and its events
- `sessions.update` to send tool results
- `skills.get` to download the agent's skills

`roles/claude.viewer` falls short, since it lacks both `environments.processWork` and `sessions.update`.